A maintenance planner is chasing a recurring fault and asks whether a similar machine ever had the same trouble. If an assistant searches once and answers that there is no record, she may stop looking while the record sits in the system.

The Claude for Manufacturing plugin, in Anthropic's `claude-plugins-official` repository, names this failure in its shared file `computed-figures.md`. It calls it the "confident absence" and places it beside the first failure, wrong numbers written from memory. The file's examples are "The sister machine has no bearing history" and "There is no PM plan in the library," each said after one search about a record that was there. To prevent it, the plugin's skills are told to cite the exact query or filter behind any negative claim, so the planner can see what was actually looked for.